The 50% discount for Claude API batch processing is not limited to ordinary input and output tokens. It covers every token in the request, including the tokens billed as prompt-cache writes (storing a prefix in the cache) and prompt-cache reads (reusing a stored prefix). The batch discount and prompt caching therefore stack, and a developer does not have to choose one over the other. One caution applies when estimating the combined saving: cache hits inside a concurrent batch are best-effort.